Vercel Sandbox and Vercel Workflows are the two Vercel products behind CodeRabbit's coding agents, which write and test code. Vercel Sandbox runs each agent's code in an isolated Linux microVM with its own filesystem and network, away from other jobs and from CodeRabbit's own systems. Vercel Workflows coordinates the work, so long-running jobs can pause, resume and finish without hitting a time limit.